The Intuit Accountant Suite connector lets Claude write to QuickBooks client books for accounting and bookkeeping firms. It can record bills, expenses, payments, deposits, transfers and adjusting journal entries. On the billing side, it can create, update, send and duplicate both invoices and estimates. It can also set up recurring invoices.